A cautious developer at a hotel group added a rule to his gateway: remember every token ID and refuse any that shows up twice. Now Claude's first request succeeds and nearly all of the following ones fail.

That rule doesn't suit Claude Tag's federated agent access. Claude reuses a token for a session's requests to the same gateway for about five minutes, or until the gateway answers 401 to it, so the `jti` claim (the token ID) repeats by design. A gateway that treats a repeated `jti` as a replay rejects almost everything.

He should remove per-request replay detection from the gateway and rely on four checks instead: the token's signature, its audience, its expiry, and its subject.